A developer moving a beekeeping-advice agent onto her own servers has `claude-opus-4-6` hardcoded from an earlier build and wonders whether she must switch models first. She doesn't: Claude Managed Agents supports it. Managed Agents, including monitoring and stopping self-hosted workers (the processes on her machines that claim queued work), is in beta under the header `managed-agents-2026-04-01`.

The supported models, by family:

- Fable: `claude-fable-5-2`, `claude-fable-5-1`, `claude-fable-5`
- Mythos: `claude-mythos-5-2`, `claude-mythos-5-1`, `claude-mythos-5`, `claude-mythos-preview`
- Opus: `claude-opus-5-6`, `claude-opus-5-5`, `claude-opus-5`, `claude-opus-4-8`, `claude-opus-4-7`, `claude-opus-4-6`, `claude-opus-4-5-20251101`
- Sonnet: `claude-sonnet-5-6`, `claude-sonnet-5-5`, `claude-sonnet-5`, `claude-sonnet-4-6`
- Haiku: `claude-haiku-5-5`, `claude-haiku-4-5-20251001`

Two IDs carry a date suffix, `claude-opus-4-5-20251101` and `claude-haiku-4-5-20251001`, so she should copy those in full if she tries them later.